**Which string identifies a text editor call in the response?**

An application scanning a Claude Messages API response for file-editing requests has two candidate strings from its own tool definition: `"type": "text_editor_20250728"` and `"name": "str_replace_based_edit_tool"`. A returned block shows which of them reappears:

```json
{
  "type": "tool_use",
  "id": "toolu_02B19r91rw91mr917835mr9",
  "name": "str_replace_based_edit_tool",
  "input": {"command": "view", "path": "src/"}
}
```

The block's own `type` reads `tool_use`, so the dated version string is not the one to look for. Calls to the text editor tool are recognized by `name`.